**Getting Claude Code to pick the right specialist**

To have Claude Code hand matching tasks to a reusable specialist without being asked, say when the specialist should be used as well as what it can do. A label like "security expert" names only a capability. The wording "Reviews code for security issues before commits" adds the trigger, and Anthropic's subagents guide of April 7, 2026 says it routes better. This wording belongs in the custom subagent's description field, which Claude consults when deciding whether to delegate.